A manufacturer's employees all log in through Okta, and nobody wants to create Google accounts for thousands of them just so they can use Claude models on Google Cloud.

In-app Workforce Identity sign-in in Claude Desktop on 3P, with Google Cloud's Agent Platform (formerly Vertex AI), covers this case. The administrator sets `inferenceVertexWorkforceAudience` to the workforce-pool provider audience. Once it is set, sign-in uses the company's own identity provider plus a GCP STS token exchange instead of a Google identity. The identity provider itself is described in `inferenceVertexWorkforceOidc`.

If STS billing and quota should land on a separate GCP project, she sets `inferenceVertexWorkforceUserProject`; left unset, it defaults to the Vertex project ID. These keys are available since version 1.10628.0. A value delivered by a bootstrap server needs user approval by default, while one set in an MDM profile needs none.